**Q: If the cookbook's calculator has no trig or square root, how did the agent still solve the projectile problem?**

It substituted plain arithmetic. In the sample report of the Claude Cookbook "Tool evaluation" notebook (September 10, 2025, model set to `claude-sonnet-4-6`), the task was a 45-degree launch at 50 m/s, measured after 2 seconds. The agent used 0.7071 for both cos(45°) and sin(45°), and `**(1/2)` in place of `sqrt`:

```python
50 * 2 * 0.7071                       # 70.71
50 * 0.7071 * 2 - 0.5 * 9.8 * (2**2)  # 51.11
((70.71)**2 + (51.11)**2)**(1/2)      # 87.2475569858549
```

With no rounding function available, it rounded the result itself to `87.25`, which matched the expected answer. The task took 12 tool calls and 31.06s.